**Q: I run a Claude Code plugin marketplace. What fields can I put in a plugin's entry, and what is `strict` for?**

A marketplace entry, the record that lists a plugin in your marketplace, accepts two sets of fields: its own entry fields, including `strict`, and every plugin manifest field except the directory listing fields. The manifest is the plugin's `.claude-plugin/plugin.json`, so component fields such as `commands`, `agents`, and `skills` can appear in an entry.

`strict` decides whether the entry may add components to a plugin that has its own `plugin.json`. It defaults to `true`, so leaving it out is the same as setting it to `true`. For a plugin without a `plugin.json`, the entry serves as the manifest regardless of `strict`.